The Usage page of the Console, at `console.anthropic.com/settings/usage` when the feature was announced, became home to rate limit charts on September 5, 2025. Anthropic launched the charts so that developers could monitor two things over time: their Claude API rate limit usage and their caching rates. Both were presented on that one page.